WG consensus is the authority level that the MCP Progressive Disclosure Working Group applies to technical design within its scope. The group explores how Model Context Protocol primitives (tools, resources, prompts and tasks) might be organized beyond flat lists, and design choices in that area are agreed by the working group collectively. They are not among the matters, such as meeting scheduling, that the WG Leads settle autonomously.